# Glossary: the vocabulary of cursor reads on the Compliance API Activity Feed

**Activity Feed.** The list of `Activity` objects that the Claude Compliance API serves at `GET https://api.anthropic.com/v1/compliance/activities`.

**Cursor.** A value that a client saves from one response and sends back, unchanged, on a later request. A saved cursor stays valid when keys are rotated.

**`first_id` and `before_id`.** The pair for incremental reads. The client keeps `first_id` from the final response of a run and passes it as `before_id` on the next run, which returns activities newer than the cursor:

```bash
# before_id is the first_id from a previous response
curl --fail-with-body -sS -G \
  "https://api.anthropic.com/v1/compliance/activities" \
  -H "x-api-key: $ANTHROPIC_COMPLIANCE_ACCESS_KEY" \
  -H "anthropic-version: 2026-10-21" \
  --data-urlencode "limit=5000" \
  --data-urlencode "before_id=activity_01DeFgHjKmNpQrStUvWxYzAb"
```

**`last_id` and `after_id`.** The pair for a backfill. Saving `last_id` and sending it as `after_id` walks the feed in the opposite direction.

**`has_more`.** The flag that says whether to keep paging. While it is `true` on a `before_id` read, the client is not caught up.

**Adjacent page.** Every response begins next to the cursor that was passed. A `before_id` walk therefore approaches the present one page at a time, and the pages still unfetched are the newer ones, between the response's `first_id` and now. They remain unread until the loop completes or runs again.

**Catch-up loop.** The production routine that collects everything recorded since the last poll. Each iteration requests `GET /v1/compliance/activities?before_id={cursor}&limit=5000`, stores the page's `data`, moves the cursor to the page's `first_id` if that value is not null, and exits when `has_more` is false.

**Persist.** Writing the cursor to storage that lasts between runs. It happens once, after the loop has ended with `has_more` equal to `false`.